Shoppers at a garden center chain ask its new Claude chat assistant which of the store's own soil mixes suits blueberries. The catalog holding that answer lives in a database that the developer never connected to the conversation.

For a support chatbot on Claude Platform to provide product information, Claude must have the necessary information in its context, meaning the material it is given to work from. Anthropic makes this point in its car insurance example, where explaining electric vehicle coverage requires the coverage details to be in Claude's context.

The requirement might imply that a RAG integration is necessary. RAG, or retrieval-augmented generation, retrieves relevant material and supplies it to the model. It is a possibility to assess, not a fixed rule, so the developer decides whether retrieval is needed to get the soil catalog into Claude's context.